**Some people who find our connector in Claude don't have an account with us yet. Can they create one while they're connecting?**

Yes, if your connector is Verified. For a Verified MCP connector in Anthropic's directory, you can add Claude as a sign-in option, which lets people sign up for your product while they connect. An MCP connector here means a remote MCP server that people connect to in order to reach your app or data.

The Verified condition is the thing to check. Connector submissions are approved as Community connectors by default, and Anthropic decides which listings get the Verified label. There is no separate application for that label.